**How the law-student plugin learns a student's format, voice and professors**

Four kinds of tailoring in Anthropic's claude-for-legal law-student plugin depend on documents the student shares. Past exams reveal professor patterns for `/law-student:exam-forecast`, and graded essays show a writing voice for `/law-student:legal-writing`. Feedback patterns inform `/law-student:irac-practice`, while the student's outline format and depth guide `/law-student:outline-builder`. These seed documents are gathered in a 3-5 minute step named "Materials", which is Part 4 of `/law-student:cold-start-interview`.